Extra queries in `/math-proof:siege` (math-proof plugin) are additional question files that the judge sub-agent writes during a draft or refine step. They are run as a wave of workers, and the same judge step is then relaunched once with this first paragraph added, where `DIR` is the run directory:

"Your extra queries have been answered: read DIR/extra_q*.answer.md (the index says which exist). Finish the step now; do not write further extra queries in this step."

Any second batch of extra files from the relaunched step is left on disk unanswered.